The context document in Claude Academy's AI Fluency for K-12 Educators course is a short, reusable document that gives AI context about the educator who builds it. It starts with the educator's values. Educators use it throughout the course and expand it as they learn how they want to use AI in their practice, so the first version is a starting point that grows over later lessons.